The `financial-statements` skill, from the finance plugin in Anthropic's knowledge-work-plugins repository, names two disclosure rules in its GAAP notes for the cash flow statement (ASC 230 / IAS 7). Interest paid and income taxes paid must be disclosed, and the disclosure may sit either on the face of the statement or in the notes. Non-cash investing and financing activities are disclosed separately; the skill's examples are assets acquired under leases and stock issued for acquisitions.